Kenji runs product for an event-ticketing service. The payments team has told him their integration will arrive three weeks late, and he worries about what else is stacked behind it, including work promised before a festival's on-sale date.

Shifting dates is the move-timeline operation of the roadmap-update skill in Anthropic's Product Management plugin. The skill gives Claude three instructions for it. Claude is to ask why the dates are moving, with scope change, dependency slip and resource constraint as the listed reasons; Kenji's is a dependency slip. Claude is to identify downstream impacts on dependent items, meaning the work that waits on the delayed integration. And Claude is to flag items that move past hard deadlines, such as the on-sale date. Kenji can start with:

```
/roadmap-update payments integration slips three weeks
```